**Q: My Claude Agent SDK app loads a GitHub MCP server from `.mcp.json`. Someone said it has to be a "named server" for the first turn to wait for it. What makes a server named?**

You name an MCP server by listing any of its tools in `allowedTools`, or in a `permissions.allow` rule inside the `settings` option. A single tool such as `mcp__github__list_issues` is enough, and so is a wildcard such as `mcp__github__*`:

```typescript
allowedTools: ["mcp__github__list_issues"]
```

Naming matters for timing. When no other wait rule applies, a still-connecting server from a plugin or a settings file gets up to 2 seconds of first-turn wait if it is named or sets `alwaysLoad: true`, and no wait otherwise. Check your version, though: before Claude Code v2.1.284, naming a server had no effect on the first-turn wait.